A C# developer who wants vision, citations or search results in a Claude API call has no reason to switch to the beta client path for them. The same holds for system messages placed mid-conversation and for working with request and response headers. The Anthropic C# SDK classes all of these as non-beta features, which means that they are used through `client.Messages.*`.